The `thinking` text of a progress update block is a summary, not Claude's complete note. A progress update is a short message that Claude writes between tool calls for the person watching an agent, and the Messages API fills in its text when `thinking.display` is `"updates"` (beta `thinking-display-updates-2026-08-18`). When the block is returned in `messages`, Claude gets its full note on the next request.